`toolset_name` is a field on the `tool_use` blocks that Claude Opus 5.6 sends with the computer use toolset `computer_toolset_20260801`. The agent loop copies it onto the matching result. Java and PHP call it `toolsetName`, while C# and Go call it `ToolsetName`. Two more rules apply to that loop. The action comes from the block's `name` (`Name` in C# and Go), not from `input.action`. All `tool_use` blocks in the turn must be processed, since Claude Opus 5.6 can issue several actions together.